**Q: Is the Design and Slides beta in Claude Desktop limited to Amazon Bedrock?**

No. The Design and Slides beta, announced in Anthropic's Claude changelog on November 19, 2026, works when Claude Desktop runs through a provider that your organization configures. Amazon Bedrock is one example, and the others named are Google Cloud, Microsoft Foundry, and a compatible gateway that your organization operates. With Claude Desktop version 4.16336.0 or later running through one of these, you can ask Claude for a design, such as a wireframe, or for a slide deck. Once Claude has made it, you edit the result directly in the artifact, the item in Claude that holds the design or deck.